After generating a fresh Kotlin project, Malik, a student on a software course, was unsure which Gradle plugins his weather server for Claude needed or how Gradle would find the entry point. The Kotlin Model Context Protocol (MCP) weather server tutorial answers both in the `build.gradle.kts` that replaces the generated one.

It applies four plugins and names the main class:

```kotlin
plugins {
    kotlin("jvm") version "2.3.20"
    kotlin("plugin.serialization") version "2.3.20"
    id("com.gradleup.shadow") version "8.3.9"
    application
}

application {
    mainClass.set("MainKt")
}
```

Both Kotlin plugins use version 2.3.20, and `com.gradleup.shadow` is at 8.3.9. The same file also declares the `mavenCentral()` repository and the dependencies, including the MCP Kotlin SDK. With the whole file in place and JDK 17 or higher installed, Malik verifies the setup by running:

```bash
./gradlew build
```